**`--bedrock-region`: sending `ant` traffic to `bedrock-runtime`**

`--bedrock-region` tells the latest version of the `ant` CLI to call Claude on Amazon Bedrock's `bedrock-runtime` endpoint, and the `ANTHROPIC_BEDROCK_REGION` environment variable, shown below, does the same. The region loses to several other settings, which can send the request elsewhere: `ANTHROPIC_API_KEY`, `ANTHROPIC_AUTH_TOKEN`, an `ant` profile chosen through `--profile` or `ANTHROPIC_PROFILE`, Workload Identity Federation variables, and settings for other cloud platforms. Leave those unset. Claude Opus 5.6 also has a data retention requirement to meet first.

```bash
ANTHROPIC_BEDROCK_REGION=us-west-2 ant messages create \
  --model global.anthropic.claude-opus-5-6 \
  --max-tokens 1024 \
  --message '{role: user, content: "Hello, world"}'
```